**In OAuth setups I've run before, extra scopes got added to the existing grant. Same deal when I add `offline_access` in Claude's Linked billing?**

No, there is no in-place upgrade. In Linked billing (beta), a connection ties a customer's Claude organization to one of your user profiles so that you can bill requests to them. If that connection has only `billing:attribution` and the customer approves with `offline_access` added, the code exchange ends the old connection and its OAuth tokens and creates a fresh one with a different ID. Save the new connection ID and the new OAuth tokens in place of the old values.

Plan for failure too: if this exchange fails with a 5xx response, the earlier connection might have ended already.